The Bitpanda Claude Plugin, found in the Claude plugin marketplace, lists twelve tools. In the order that its listing gives them, they are `get_portfolio_history`, `get_portfolio_holdings`, `get_ticker`, `list_assets`, `list_available_currencies`, `list_operation_history`, `get_api_key_info`, `get_crypto_asset_networks`, `get_margin_leverage_multipliers`, `list_cards`, `list_card_transactions` and `list_earn_configs`. The first two have "portfolio" in their names, and two of the last three refer to cards.